Whether paging is your job depends on the client. An SDK or the `ant` CLI fetches all pages of a Claude Enterprise cost report, such as the Usage and Cost Analytics API's beta report by claude.ai project and project tag, with no extra work. With cURL, each page is a separate request that you send yourself. Keep the request identical, stop once `has_more` comes back `false`, and until then copy each response's `next_page` value into the `page` parameter.